Enterprise TLS proxies work with Claude Code without extra setup from version 2.1.101 onward, because that release added trust in the OS CA certificate store as the default. Users who prefer to rely solely on the bundled certificate authorities, leaving the operating system's store out, can do so with the setting `CLAUDE_CODE_CERT_STORE=bundled`.